`inference_geo: "us"` applies a 1.1x pricing multiplier on Claude Platform on AWS when the model is Claude 4.6 or later. The value requests US-only inference:

```
inference_geo: "us"
```

The other value, `"global"`, is the default and is charged at standard pricing. As an example, Claude Sonnet 4.6 output tokens have a standard price of $15 per million, which becomes $16.50 per million under the `"us"` setting.